Who receives an organization-admin token exported in a developer's shell? If the shell points Claude API traffic at a proxy or gateway, that intermediary does. Clearing the setting first keeps the `org:admin` token for Anthropic's Admin API away from it, but the shell then bypasses the proxy or gateway until the setting is restored or the shell is closed. Do one of the two afterwards. The setting is the environment variable `ANTHROPIC_BASE_URL`, and the order of the `ant` CLI steps is:

```bash
unset ANTHROPIC_BASE_URL
export ANTHROPIC_AUTH_TOKEN=$(ant auth print-credentials --profile admin --access-token)
```